**After the rerun passes: a Docker Compose MCP tunnel behind a forward proxy**

This how-to is for a Claude Enterprise MCP tunnel on Docker Compose whose setup failed, was run again once the network's HTTP forward proxy was ready, and now passes.

**1. Retire the setup token, if the tunnel has one.** The Secret deletion that Helm installs perform doesn't apply to Docker Compose. Ask an Owner to revoke the token under **Setup tokens** on the tunnel's page right away.

**2. Collect certificate authority (CA) fingerprints.** Print one from each install's own deployment directory, covering stopped installs and installs that share a host. If the tunnel also has Helm installs, use each one's own name and cluster context. An added host relies on its first host's CA, and the forward proxy's CA isn't expected among the results. The Owner compares the set with **Certificates** on the tunnel's page.

**3. Return to the interrupted work.** Complete the install or procedure that failed. Then complete whatever is left of the repair you were following.

**4. See how the tunnel client reaches Anthropic.** In the deployment directory, run:

```bash
docker compose exec tunnel-client /tunnel-client doctor --config /etc/tunnel-client/config.yaml
```

Both `relay.anthropic.com` hostnames should have a `path` line naming the forward proxy and an `auth` line that starts with `OK`.

**5. Repair a missing proxy path.** If a hostname has no `path` line with the proxy's name, give the tunnel client the proxy's address and remove any `NO_PROXY` entry matching that hostname. On Helm, the address belongs under `tunnel.client.extraEnv`. Apply the change, and repeat step 4.